**Q: If the first install has to come out early, where do its added hosts fit in the timeline? It's my first certificate option change on a Claude Enterprise MCP tunnel.**

They leave first and return near the end. Early removal happens before the second install (the one with the new certificate option) is set up, and the sequence is:

1. Remove the first install's added hosts.
2. Remove the first install, using its own name and directory. An Owner revokes its certificate authority there if nothing else uses it.
3. Set up the second install.
4. Once the second install has passed the setup page's tool call test, add the hosts back with the second install as their first host.